Auto-compact in the Code tab of Claude Desktop, where Claude Code compacts a long session by itself, changed for third-party (3P) deployments in v18.19841.1 (2026-12-01). On a model with a 1M-token context window, Claude Code began to compact a long session near 400K tokens and to show a notice saying so. A user who wants to keep 1M for that model types this command:

```
/autocompact 1m
```